**Problem, design, outcome: tracing Intercom's Fin through to Fundrise**

**The problem.** Fergal Reid, VP of AI at the customer service platform Intercom, argued that support is very expensive to deliver. "Support reps spend a lot of time searching for authoritative answers, even for questions they've seen before," he said, adding that businesses must choose between slower response times, lower quality, or hiring in an unsustainable fashion.

**The goal.** Reid said Intercom never wanted its AI agent Fin to be a "deflection engine," a tool that frustrates customers and gets in their way. The company holds that truly resolving questions is the better approach over the long run.

**The design.** Intercom integrated Claude into Fin around four capabilities, which Anthropic's case study of Intercom calls pillars. Knowledge means generating accurate answers from a company's entire knowledge base. Behavior covers matching each business's tone of voice while following its policies and procedures. Actions are steps taken for the customer, such as processing refunds and managing account changes. Insights are AI-generated analytics spanning the support operation.

**The outcome at one customer.** Fundrise, a real estate investment platform, appears in the case study as a growing company. Within three months of implementing Fin, it automated over 50% of its total support volume and maintained a 95% response accuracy rate. When seasonal support spikes came, Fin helped bring case volume down by nearly 50% year-over-year. Staff work changed as well: the Investor Relations team could focus on complex investment strategy questions instead of routine password resets or account statement queries.